Some Claude API code writes the opening of the assistant message itself, a technique called prefill. During an upgrade to a newer Claude model, such code can be rewritten to use structured outputs in the cases where structured outputs apply. This prefill replacement is one of the jobs carried out by `/claude-api migrate`, the model migration subcommand of the `claude-api` skill that ships with Claude Code.